**Q: Intuit Accountant Suite plugin for Claude: which bookkeeping tasks?**

Its Claude marketplace listing names three kinds of bookkeeping work. You can categorize and match transactions, you can reconcile accounts, and you can close the books. The listing also mentions running reports, giving P&L, balance sheet and A/R and A/P aging as examples. All of this is done on client books that the plugin brings into Claude together with your firm permissions. You decide which of these actions need your approval, and completed work is recorded in a full audit log.